Sunniva, a technical writer trying out the copilot-kit-ag-ui demo in Anthropic's claude-quickstarts repository, installs the dependencies and starts the server with placeholder IDs. The server runs, but the chat page she expected at the root address is not served.

She skipped the build. The demo's `verify` skill warns that static serving, the server's delivery of the compiled web app files, only activates when the `web/dist` directory exists. Its instruction is to run `npm run build` before probing a server started with `npm start`. The skill's own sequence follows that order:

```sh
npm install && npm run build
ANTHROPIC_API_KEY=sk-ant-test ANTHROPIC_ENVIRONMENT_ID=env_x \
  ANTHROPIC_AGENT_ID=agent_x ANTHROPIC_AGENT_VERSION=1 PORT=8799 npm start
```

Once Sunniva builds first and then starts the server, `GET :8799/` returns the built `web/dist/index.html`.